`advisor_20260301` is the `type` string for the advisor tool on the Claude API. It is a server tool, so execution happens on Anthropic's infrastructure and not in your application. Using it takes two pieces in the request: an entry with that `type` in the `tools` array and the beta header `advisor-tool-2026-03-01`, which the tool requires.